A spending notification for Claude Managed Agents needs a signal that means only one thing: this session hit its budget and has paused. The idle webhook, `session.status_idled`, is too broad, because it also fires when the agent is merely waiting for input. The narrower type is `session.budget_reached`. Its frequency is capped per budget value, with one firing at most for each. Subscribe the endpoint to it in the Console under Manage > Webhooks before it is needed, since events emitted earlier are not backfilled.